PayPal's `list_transactions` call may be rate-limited when it is made multiple times in rapid succession, according to the content-strategy skill in Anthropic's Small Business plugin. Looping through date ranges is the skill's example of such a pattern, and PayPal may then return 429 errors. Without retry logic, the skill fails mid-analysis when it should degrade gracefully. The bad outcome is written as:

```
Call list_transactions → 429 error → Skill crashes
```